# Case study: closing a Claude Tag pilot with two different outcomes

A Claude Enterprise organization piloted Claude in two Slack channels, both declared as `anthropic_beta_claude_tag_slack_channel` resources in Anthropic's Terraform provider. The provider uses the Claude Tag API, which is in beta and open to Claude Enterprise organizations only. When the pilot ended, the pilot's Terraform configuration had to be emptied, and each channel needed a different exit.

## The design channel stays

The designers wanted to keep using Claude, so the channel had to remain in Claude Tag without Terraform. The team replaced its resource block:

```hcl
removed {
  from = anthropic_beta_claude_tag_slack_channel.design

  lifecycle {
    destroy = false
  }
}
```

The channel also had two `anthropic_beta_claude_tag_bundle_target` resources, each attaching a Claude Tag Bundle, and each became a `removed` block with `destroy = false`. A single `terraform apply` finished the three-step release.

## The sandbox channel goes

Nobody needed the sandbox channel in Claude Tag, so the team chose to destroy its resource. That path removes the channel and permanently deletes its settings, sessions, memory, and other Claude Tag data.

The first apply set `deletion_protection = false` on the resource and `enabled = false` in `settings`, because the API usually refuses a removal while Claude is on. A restricted compliance configuration would have allowed removal with Claude on and `enabled` unchanged, but this organization had none.

Between the two applies, an engineer opened the channel in claude.ai. The Terraform files couldn't show everything at stake, because removal also deletes configuration that Terraform doesn't display, the channel's list of plugins included. She then exported the transcripts the team had to keep, which name the channel by its agent ID. Only then did she delete the resource block and run `terraform apply` a second time.